Braintrust and Amazon CloudWatch Omni both accept OpenTelemetry traces of Claude requests as Anthropic partners, and both descriptions concern agents. Braintrust is an active observability platform for agents. Amazon CloudWatch Omni is for building, observing, evaluating and optimizing agents. The Claude API and the Anthropic SDK create the traces, each the complete record of one request, and the OpenTelemetry Protocol (OTLP) carries them to the chosen platform.